# Code review: Managed Agents code moving to the Claude API Java SDK v3

A pull request upgrades to Java SDK v3, which uses Claude API version `2026-10-21`, but it leaves this Managed Agents beta code as it was:

```java
BetaManagedAgentsTextBlock block = BetaManagedAgentsTextBlock.builder()
    .type(BetaManagedAgentsTextBlock.Type.TEXT)
    .text("Hello Claude!")
    .build();

if (message.type().equals(BetaManagedAgentsAgentMessageEvent.Type.AGENT_MESSAGE)) {}
```

**Comment on the builder.** The nested `Type` enum had one member, and v3 removes it. Required one-value fields are now a `JsonValue` that the builder supplies, so the `.type(...)` call should be deleted. Nearly all affected fields are the `type` of a class under `com.anthropic.models.beta`, in `agents`, `deploymentruns`, `deployments`, `dreams`, `environments`, `memorystores`, `sessions`, `userprofiles`, and `vaults`. With `text` as its only remaining required field, this class also gains a factory method, `BetaManagedAgentsTextBlock.of("Hello Claude!")`.

**Comment on the condition.** The `type()` accessor is gone from these classes. Use `_type()`, which returns `com.anthropic.core.JsonValue`, and compare it with another `JsonValue`.

```java
BetaManagedAgentsTextBlock block = BetaManagedAgentsTextBlock.builder()
    .text("Hello Claude!")
    .build();

if (message._type().equals(JsonValue.from("agent.message"))) {}
```

**Comment on permission policies.** Please search the branch for `of(type)` and `ofAlwaysAllow(type)` style calls. A class with no required fields left loses `of(type)`, and the unions containing it lose the overload that accepted the enum. An empty builder replaces them:

```java
BetaManagedAgentsAlwaysAllowPolicy.builder().build();
```

**No change requested on union handling.** Code that distinguishes a union's variants through `is*()`, `as*()`, or the visitor works the same in v3 and should stay.